An Enterprise Admin API key is the credential for the Claude Tag API, the Claude Enterprise beta that manages Claude's settings in Slack. A developer asks the organization's primary owner to create it. The key must have the `read:claude_tag` scope, and it needs `write:claude_tag` in addition if it will make changes. Sample code for this API reads the key from `ANTHROPIC_API_KEY`.